**The Zoom plugin's Smart Embed CRM guide covers more than click-to-call, right? I think SMS is in there too.**

That's right. The "Zoom Phone Smart Embed CRM Integration" guide, in the partner-built Zoom plugin of Anthropic's knowledge-work-plugins GitHub repository, names four high-value use cases, and SMS follow-up with status tracking is one of them.

Click-to-call from an account or contact table is the first on the list. The other two are post-call disposition and notes sync, and real-time supervisor dashboards that use webhook updates. All four belong to the CRM communication workflows that the guide describes building from Zoom Phone Smart Embed, OAuth-authenticated Zoom Phone APIs, and webhook/event ingestion.